**Where does `browser.close()` go in TypeScript?**

*I put `await browser.close()` on the last line of my script, after the loop. A reviewer flagged it. What's the expected pattern?*

Put it in a `finally` block. For the browser toolset (beta) in Anthropic's TypeScript SDK, you construct the provider's driver, then create and iterate the tool runner inside `try`:

```typescript
import Anthropic from "@anthropic-ai/sdk";
import { ExampleBrowser } from "example-browser-provider"; // made-up provider

const client = new Anthropic();
const browser = new ExampleBrowser();
try {
  const runner = client.beta.messages.toolRunner({
    model: "claude-opus-5-6",
    max_tokens: 1024,
    tools: [browser],
    messages: [{ role: "user", content: "Open example.com and tell me its heading." }]
  });
  for await (const message of runner) {
    console.log(message);
  }
} finally {
  await browser.close();
}
```

The tool runner never closes the toolset, and a `finally` block still runs if the loop throws. `ExampleBrowser` and `example-browser-provider` are made-up names to replace with a real provider's class and package.